The drift-analysis template of the portfolio-rebalance-review skill, in Anthropic's Claude for Financial Advisors plugin, opens with six headings in a fixed order: Executive Summary, Data Note, Current Allocation, Drift vs. [Reference], Risk & Scenario Analysis and Further reads. The bracket in the fourth heading is replaced by the label of the reference that the portfolio is measured against. Not all six appear every time. The drift, risk and further-reads parts are each left out when they do not apply to the run.